`/workspaces/assets` is the Zoom Rooms API collection for workspace assets. The `rooms.md` inventory in the partner-built Zoom plugin (anthropics/knowledge-work-plugins) lists GET on it to get all assets and POST to create one. A single asset is addressed by `{assetId}`, where GET reads it, PATCH edits it and DELETE deletes it.

```
GET    /workspaces/assets
POST   /workspaces/assets
GET    /workspaces/assets/{assetId}
PATCH  /workspaces/assets/{assetId}
DELETE /workspaces/assets/{assetId}
```